**From JSON fields to command-line flags**

Someone who knows the Messages API body, with its `model`, `max_tokens` and `messages` fields, can express the same request to Claude Opus 5.6 as shell flags. The model ID goes to `--model`, the token number to `--max-tokens` (spelled with a hyphen), and the user turn to `--message` (singular). The command in Anthropic's `ant` CLI that accepts them is `ant messages create`:

```bash
ant messages create --model claude-opus-5-6 --max-tokens 1024 --message '{role: user, content: "Hello, Claude"}'
```